**With Claude Tag read-only mode on, can Claude's access still grow?**

*I've run infrastructure as code for years and I worry about drift. Does read-only mode guarantee Claude only reaches what our pipeline granted?*

It doesn't. Claude Tag read-only mode refuses most manual changes in claude.ai and Slack, but it permits some changes to Claude Tag Bundles, which give Claude access to things such as repositories. People can therefore still widen that access. Add a drift check to the scripts or Terraform setup that call the Claude Tag API (beta, Claude Enterprise only). For every Bundle, compare four things with what the pipeline set: repositories, plugins, credentials, and domains. This comparison catches some of the allowed changes, so don't treat it as complete coverage.